**How `resized_size` computes Claude's image size (Python)**

`resized_size`, Anthropic's reference helper, returns the size Claude resizes an image to before padding. A candidate fits when both edges, rounded up to multiples of 28, stay within `max_edge` and the count of 28x28 patches (one visual token each) stays within `max_tokens`. Fitting images come back unchanged. Others get a binary search along the long edge for the largest aspect-preserving fit. Defaults are standard-tier limits.

```python
import math


def count_image_tokens(width: int, height: int) -> int:
    return math.ceil(width / 28) * math.ceil(height / 28)


def resized_size(
    width: int,
    height: int,
    max_edge: int = 1568,
    max_tokens: int = 1568,
) -> tuple[int, int]:
    def fits(w: int, h: int) -> bool:
        return (
            math.ceil(w / 28) * 28 <= max_edge
            and math.ceil(h / 28) * 28 <= max_edge
            and count_image_tokens(w, h) <= max_tokens
        )

    if fits(width, height):
        return (width, height)
    if height > width:
        resized_h, resized_w = resized_size(height, width, max_edge, max_tokens)
        return (resized_w, resized_h)

    aspect_ratio = width / height
    lo, hi = 1, width
    while lo + 1 < hi:
        mid = (lo + hi) // 2
        if fits(mid, max(round(mid / aspect_ratio), 1)):
            lo = mid
        else:
            hi = mid
    return (lo, max(round(lo / aspect_ratio), 1))


print(resized_size(1075, 1520))  # (924, 1307)
```